**My agents are defined. How do I actually start a run?**

*I created an orchestrator and a search worker in Claude Managed Agents with the Python SDK. How does my question reach them?*

Three calls do it, as in the Claude Cookbook orchestrator-pattern notebook. Create an environment for the team to run in, open a session for the orchestrator, and send the question as a `user.message` event. Below, `orchestrator` is your existing orchestrator agent and `QUESTION` is the research question as a string.

```python
import anthropic

client = anthropic.Anthropic()
BETAS = ["managed-agents-2026-04-01"]

env = client.beta.environments.create(
    name="research-fanout",
    config={"type": "anthropic_cloud", "networking": {"type": "unrestricted"}},
)
session = client.beta.sessions.create(
    agent=orchestrator.id,
    environment_id=env.id,
    budget={"type": "limit", "max_list_cost": {"currency": "USD", "amount": "1000"}},
    betas=BETAS,
)
client.beta.sessions.events.send(
    session.id,
    betas=BETAS,
    events=[{"type": "user.message", "content": [{"type": "text", "text": QUESTION}]}],
)
```

Managed Agents is a beta feature. The `budget` caps the whole team's list cost at $10, and the session pauses if it reaches that cap.